**I'm fairly new to nginx. Could you show me the actual config block for forwarding the socket of a Zoom RTMS app that lives under a subpath?**

Here is the block from the RTMS quickstart in the Zoom plugin of Anthropic's knowledge-work-plugins repository (RTMS stands for Zoom Realtime Media Streams):

```nginx
location /my-app/rtms-socket {
    proxy_pass http://YOUR_RTMS_BACKEND_HOST:3000/rtms-socket;
    proxy_http_version 1.1;
    proxy_set_header Upgrade $http_upgrade;
    proxy_set_header Connection "upgrade";
}
```

Requests that arrive at the prefixed path `/my-app/rtms-socket` are forwarded to `/rtms-socket` on port 3000 of the backend, so the prefix is dropped on the way through. Two values are placeholders: put your backend's host in place of `YOUR_RTMS_BACKEND_HOST`, and your own prefix in place of `/my-app`. The remaining three lines set HTTP/1.1 and pass the upgrade headers for the WebSocket connection.